A property-inspection report tool assembles its agent's tools by hand in Python so that it can add a photo-captioning action. The developer also attached a bundle of report-formatting scripts to the agent, and has penciled in a startup step to fetch them and run `chmod`.

Those bundles are skills, which Anthropic stores and copies into a self-hosted Claude Managed Agents sandbox for the session. They are downloaded to `{workdir}/skills/<name>/` before tool calls begin. With a working directory of `/workspace`, that means `/workspace/skills/<name>/`.

`AgentToolContext` performs the download when it receives both `client` and `session_id`, as in `AgentToolContext(workdir=, client=, session_id=)`. The `chmod` step can be dropped as well, because the SDK and the `ant` CLI mark downloaded skill files executable automatically. Setting permissions falls to the developer only if she implements the skills download herself.